A Bundle detach in the Claude Tag API leads Claude Tag to notify running sessions in the affected Slack channel or workspace that their access changed. The notice doesn't guarantee a full removal: those sessions might keep the plugins and instructions that came from the Bundle. A Bundle is a named set of access with optional instructions for Claude. The API is in beta and available only to Claude Enterprise organizations.